**"sonnet · medium · cached"**

"sonnet · medium · cached" is the label for the notebook's Sonnet model run at medium effort with prompt caching in the Claude Cookbook's "Cost Optimization on the Claude API" notebook (August 9, 2026). In the model-and-effort sweep of that notebook's claims-adjudication eval, it was the Pareto-optimal configuration, meaning no cheaper configuration matched its pass rate. It passed 10/10 claims in both trials, at $500 and $494 per 10k tasks ($0.0500 and $0.0494 per task). These figures describe that 10-claim eval only.